`BetaSkillVersion` is the type for a Skill version returned by `client.beta.skills` in Claude SDK releases that no longer send `skills-2025-10-02`, such as Python 1.2.0, TypeScript 0.122.0, and later. It belongs to a set of four beta-named types that carry the same shapes as the `client.skills` types:

| `client.skills` | `client.beta.skills` |
| --- | --- |
| `Skill` | `BetaSkill` |
| `SkillVersion` | `BetaSkillVersion` (PHP: `SkillVersion`) |
| `DeletedSkill` | `BetaDeletedSkill` |
| `DeletedSkillVersion` | `BetaDeletedSkillVersion` (PHP: `DeletedSkillVersion`) |